Sofia's policy service serialises its replies with a library that writes every field, filling the unused ones with nulls and empty lists. Her first approval brings the whole connection down.

Her service is a decider, the process that rules on requests for `srt-proxy` in Anthropic Sandbox Runtime, and its protocol reads frames (length-prefixed JSON messages) strictly. Optional fields are left out; sending one empty (`false`, `""`, `{}` or `[]`) breaks the protocol. So does any of these:

- bytes that are not UTF-8, or a string with a lone surrogate;
- anything but a single JSON object;
- a `null` anywhere, or a duplicate key;
- a field the message does not have;
- a header name that is not a lower-case token;
- a control character other than tab, C1 controls included, in a header value or a reason.

An allow with no edits is just this:

```json
{"t":"verdict","id":7,"action":"allow"}
```